Recurring data needs call for an extractor that can be run more than once. A user with such a need can have Claude create, refine and publish a reusable extraction agent, testing it interactively with schema previews along the way. Existing agents are searched before anything else, and batch scripts can be generated for large-scale runs of 50+ items. All of this is the work of the Agent Builder skill in Nimble, a web data plugin from the Claude marketplace.